Rania runs the platform team at a travel booking company. Some services call Claude through Amazon Bedrock, others through Microsoft Foundry, and one through the Claude API directly. Each team has its own timing log, and she wants one way to see what each call did.

OpenTelemetry fits this setup. A span is a record of one step of work, and Claude spans come from two places: the Anthropic SDK emits SDK spans, and the Claude API emits API spans.

OpenTelemetry support is stable on all of these platforms:

- Claude API
- Amazon Bedrock, including bedrock-runtime
- Claude Platform on AWS
- Claude Models on Google Cloud, both Anthropic managed and Google managed
- Microsoft Foundry

All three of Rania's routes are on that list. To get spans, her teams set up OpenTelemetry with the Anthropic SDK and with the Claude API, each of which has its own setup guide.